**I've always aimed for a minimum word count per page. What number does this audit want?**

It doesn't want a number. The audit checklist in the seo-ai-visibility skill of Anthropic's Small Business plugin includes word count among its per-page checks, but it sets no target. A page passes when it has enough words to answer the question. The checklist explains the choice in one line: "thin is a symptom, not the disease." In practice, Claude judges a page by whether the question gets answered. A brief page that fully answers it meets the check, and hitting a particular length is not what earns a pass.